**Questions and Answers: Quora Ads Optimizer - Automations.app**

**Where is the plugin filed in the Claude marketplace?**
Quora Ads Optimizer - Automations.app appears under Marketing and under APIs.

**What does its developer tier mean?**
The tier is Verified. In the Claude marketplace, that tier marks plugins that come from developers whose identity has been verified by Anthropic. The developer in this case is Automations.app.

**How many skills come with it?**
There are six skills, each a named component devoted to one Quora Ads task. They are `quora-ads-account-review`, `quora-ads-bidding-pacing`, `quora-ads-campaign-plan`, `quora-ads-contextual-targeting`, `quora-ads-conversion-measurement` and `quora-ads-creative-brief`.

**Which of the six reviews conversion tracking?**
That is `quora-ads-conversion-measurement`. Its description reads: "Review Quora Pixel and CAPI measurement, event mapping, deduplication, consent and conversion attribution."

**Is that review confined to the Quora Pixel?**
No. CAPI measurement is named alongside Quora Pixel measurement, so both fall within the scope of `quora-ads-conversion-measurement`.

**What else does the measurement skill examine?**
Four further subjects are named: event mapping, deduplication, consent and conversion attribution. An advertiser who wants to check how events are mapped, or how conversions are attributed in Quora Ads, would find both matters under this one skill. The action that the description gives for all of these subjects is to review them.